**Q: Am I right that Zoom has a separate sample just for generating JWTs for the Cobrowse SDK, apart from the quickstart?**

Yes, they are two different repositories. The partner-built Zoom plugin in Anthropic's knowledge-work-plugins repository lists official Zoom samples by product, and under Cobrowse SDK it names exactly two. `CobrowseSDK-Quickstart` is the Cobrowse SDK quickstart. `cobrowsesdk-auth-endpoint-sample` handles generation of JWTs (JSON Web Tokens) for Cobrowse. The list shows similarly named repositories for other Zoom SDKs: `meetingsdk-auth-endpoint-sample` generates Meeting SDK JWT signatures, and `videosdk-auth-endpoint-sample` generates Video SDK JWT signatures. For Cobrowse, the one to use is github.com/zoom/cobrowsesdk-auth-endpoint-sample.